An infrastructure architect at a manufacturing group looks after two very different setups. Head office runs nearly everything in the cloud, while the factory teams work on machines on site. She is asked whether AI help for updating old code can reach both groups or only the first.

Anthropic's Code Modernization Playbook treats this as a question of deployment options. It says that cloud-based and local deployment options ensure all organizations can benefit from AI assistance, regardless of their security posture or infrastructure constraints. The point belongs to the playbook's capability of flexible deployment, which it titles "Running anywhere." When she compares agentic coding solutions, she can ask each vendor whether both a cloud-based and a local option exist, and match each one to the group whose infrastructure suits it.